**Before I rely on it in CI, what's a cheap way to sabotage a Claude session and confirm the detector trips?**

Break the prefix deliberately. Run a session through your own code against a model with preserved thinking, such as `claude-opus-5-6`. On every request, send the beta header `thinking-binding-controls-2026-08-01` and this setting:

```json
{
  "thinking": {
    "type": "adaptive",
    "block_binding": {"prefix_mismatch_behavior": "drop_block"}
  }
}
```

Next, alter something that precedes the existing thinking blocks, for example by adding a `system` prompt on the third request only. The response's `input_transformations` array should list the thinking blocks that sit after the change. `"drop_block"` suits this step because it reports every invalid block instead of stopping at the first. Once you've seen the failure, remove the sabotage and run real sessions with `"error"`.